Three records result when a matter enters the portfolio kept by the litigation-legal plugin of Anthropic's claude-for-legal repository: a full narrative in `[slug]/matter.md`, a `[slug]/history.md` whose first entry is the intake itself, and a structured row added to `_log.yaml`. All sit under `~/.claude/plugins/config/claude-for-legal/litigation-legal/matters/`, where `[slug]` is the matter name in lowercase with hyphens and the year. Claude is instructed to check with the user by asking "Here's the row I'll write — any edits?" The skill that produces these records is `/matter-intake`.